Sample code meant for any Amazon Bedrock customer is best written against a Claude model that all of them are eligible for. On the `bedrock-mantle` endpoint, two Fable models fit: `anthropic.claude-fable-5-1` (Fable 5.1) and `anthropic.claude-fable-5` (Fable 5). Two Opus models fit as well, `anthropic.claude-opus-4-8` (Opus 4.8) and `anthropic.claude-opus-4-7` (Opus 4.7). The remaining choices are `anthropic.claude-sonnet-5` (Sonnet 5) and `anthropic.claude-haiku-4-5` (Haiku 4.5). These six share the access status Open.